**Procurement asked whether the embedding vendor for our Claude retrieval project is on AWS Marketplace. We picked Voyage AI. Yes or no, and where are the deployment steps?**

Yes. Voyage AI models are available on AWS Marketplace, listed through MongoDB's seller profile:

https://aws.amazon.com/marketplace/seller-profile?id=c9032c7b-70dd-459f-834f-c1e23cf3d092

The deployment instructions are in the MongoDB documentation, on the page "Deploy Voyage AI models using AWS Marketplace":

https://www.mongodb.com/docs/voyageai/management/aws-marketplace/

Tell procurement that the seller is MongoDB. Anthropic does not offer its own embedding model, and Voyage AI by MongoDB is a third-party provider. AWS Marketplace is an additional route to these models, alongside calling the Atlas Embedding and Reranking API with a model API key created in MongoDB Atlas.